**Ranking group configurations**

Ranking is the order of group configurations on the Claude Code Managed settings page of claude.ai, and it is set by dragging the configurations. The order decides what a member of several groups gets: only the configuration ranked highest is delivered. For that reason, the most restrictive or most specific groups should sit at the top. Group configurations belong to server-managed settings on Enterprise plans and aren't available yet if HIPAA is enabled.